An IT administrator who wants to test Claude for Word alone before a wider rollout can assign the add-in to just themselves; the other assignment choices are specific users, specific groups, or the entire organization. That choice comes after uploading the manifest XML file in the Microsoft 365 Admin Center under Settings, Integrated apps, through "Upload custom apps", "Office Add-in", and "I have a manifest file on this device". Selecting "Deploy" finishes this custom manifest deployment, the method meant for organizations with the Office Store disabled.